A script that tries to look up or switch the setting blocking manual Claude Tag edits will find no endpoint for it in the Claude Tag API, the beta interface for Claude Enterprise organizations. Checking its state or disabling it falls to an organization owner, who goes to Claude Tag's **Slack** page in claude.ai and opens the **Advanced** tab. That owner-controlled setting is Claude Tag read-only mode.